A first-time manager on a customer support team has never hosted anyone's first day. She needs to know, hour by hour, what happens and when she has to be present.

The output template of the `/onboarding` skill in Anthropic's HR plugin (anthropics/knowledge-work-plugins) lays out Day 1 as a table of time, activity and who joins:

| Time | Activity | With |
|---|---|---|
| 9:00 | Welcome and orientation | Manager |
| 10:00 | IT setup and tool walkthrough | IT / Buddy |
| 11:00 | Team introductions | Team |
| 12:00 | Welcome lunch | Manager + Team |
| 1:30 | Company overview and values | Manager |
| 3:00 | Role expectations and 30/60/90 plan | Manager |
| 4:00 | Free time to explore tools and docs | Self |

The manager is named in four slots: 9:00, 12:00, 1:30 and 3:00. IT or the onboarding buddy handles setup at 10:00, and the new hire spends the 4:00 slot alone.